Counsel for an importer is preparing two letters to an overseas supplier. One offers to settle a dispute and the other simply states the company's claim. She is unsure whether either needs a protective label at the top.

The demand-intake skill in the litigation-legal plugin of Anthropic's claude-for-legal repository calls this label the marking and asks about it in its "Posture for this matter" step, before the core questions. The question is whether the letter needs a "without prejudice" or "without prejudice save as to costs" marking.

According to the skill, settlement communications do need such a marking, while assertions of claim often don't. It also warns that jurisdiction matters and says to ask if unsure. Marking is set per matter rather than taken from a practice-level default, so her two letters can receive different answers.